Contact Center Integration is a use-case guide in the Zoom plugin, a partner-built Claude plugin kept in the GitHub repository anthropics/knowledge-work-plugins. Its subject is building support and engagement workflows with Zoom Contact Center, and it spans three kinds of surface: app, web, and mobile. The file is `skills/general/use-cases/contact-center-integration.md` inside the `partner-built/zoom-plugin` directory.